**Is a separate Claude Code install needed for the TypeScript Agent SDK?**

In most cases no separate Claude Code install is required, although certain installs are exceptions and need one. The reason is that a native Claude Code binary matching the developer's platform comes along as an optional dependency of the npm package. That package is `@anthropic-ai/claude-agent-sdk`, the TypeScript Agent SDK.